**What is html-plan? Someone mentioned it for planning work with Claude.**

html-plan is a community plugin listed in the anthropics/claude-plugins-community GitHub repository, which holds community-contributed plugins for Claude Cowork and Claude Code. It turns an implementation plan into one HTML page. Its README pitches it this way: "Get a plan you can read in a minute and answer in place." Answering in place means you record your choices and comments on the page itself.

One warning applies to where it is listed. The anthropics/claude-plugins-community repository is deprecated and will be archived and then deleted. Its README says that plugins installed from that marketplace may stop loading, and it directs people to install them again from claude.ai/plugins.